**Finding MCP servers from companies and the community**

Companies and community members publish their own Model Context Protocol (MCP) servers in addition to the seven current official reference servers. Someone who needs a capability that the reference set does not cover can look through those published servers at registry.modelcontextprotocol.io. That site is the MCP Registry, and its full address is https://registry.modelcontextprotocol.io/.